To record that the operations and statistics work is finished, the clinical-trial-protocol skill has Claude mark progress in a metadata file. The value "sections_complete" goes into `protocol_status`, and the step name "04-protocol-operations" is appended to the list held in `completed_steps`. Both changes belong to Step 4 (Clinical Protocol Operations and Statistics) of this skill, which ships in the healthcare plugin of Anthropic's anthropics/healthcare GitHub repository. The file that receives them is `waypoints/intervention_metadata.json`.